**Step-by-step financial analysis with Claude**

The step-by-step approach breaks a complex financial analysis with Claude into discrete steps, each acting as a checkpoint for verifying data, checking calculations and adjusting methodology. It is particularly valuable with multiple data sources or with calculations that build on each other. "Compare these 5 companies and tell me which is best" produces a black-box analysis. A better prompt is: "Let's analyze these companies step by step. First, pull their P/E ratios. Show me the results before proceeding to the next metric." P/E is the price-to-earnings ratio.